**Who pays when test users try my Linked billing app, and how much could it cost them?**

*A friend agreed to test, and I want to be upfront with her.*

Her organization pays, in real money. During testing of a Linked billing app (a beta feature on Claude Platform), Anthropic charges each test user's organization for the requests you bill to it, exactly as it would charge any customer.

There is a limit on the cap she can choose. Everyone who links while the app isn't live must set a monthly spend cap of $50 USD or less. Tell her both parts before she links: the requests you bill to her organization are real charges, and she'll need to set a cap no higher than $50 USD per month.